The comps-analysis skill in the market-researcher plugin of Anthropic's financial-services GitHub repository requires a notes and methodology section with four components. Data sources and quality covers where the data came from, what period it covers and how it was verified, with S&P Kensho, FactSet and Daloopa MCP (Model Context Protocol) sources prioritized if available for better accuracy and traceability. Key definitions come next. Valuation methodology explains how Enterprise Value was calculated, which growth rates were used and any adjustments. Analysis framework states the investment thesis, the metrics that matter most and how to interpret the statistics.